Hana built a plugin that helps marketers draft campaign briefs. Her audience spends its day on claude.ai and in Cowork and has never touched git, so handing out repository links has gone nowhere.

Anthropic's directory, at claude.ai/directory, is the place to list it. The directory is the catalog that people browse on claude.ai and in Cowork to add plugins and connectors, which puts her plugin where those marketers already look. A listing there also reaches Claude Code users, so she doesn't give up developers by choosing it.

To submit, Hana opens the developer portal at claude.ai/directory/manage; the "Submit a plugin" guide on claude.com walks through it. Submitting requires a paid claude.ai plan, and on Team and Enterprise also a role that can submit, such as Owner.